**Q: In the legal-clinic review queue, if I fix a student's draft myself before signing off, the student can still see what I changed, yes?**

Yes. That is edit-then-approve, one of three actions the supervisor-review-queue skill in Anthropic's Claude for Law School Clinics plugin offers the professor once the clinic has chosen the "formal review queue" style. You edit inline, and your edited version becomes the approved one. The original is preserved in the log so the student sees the diff, which the skill calls a teaching moment.

The other two actions are simpler. Approve sets the item's status to approved, notifies the student and logs the action. Return sends the item back with your note, and the student revises and resubmits it.